**Q: Need more Claude web search throughput. Who do I ask, and how do I check the current cap?**

Both answers are on one page. Open the Rate limits page in the Claude Console, at https://platform.claude.com/spending/rate-limits, to see your organization's rate limit for the web search tool. To request a higher limit, contact sales from that same page.

The limit is worth checking before you submit search-heavy work to the Message Batches API, because that API throttles web search requests per organization and large batches with many searches might take longer to finish. When a search exceeds the rate limit, the `web_search_tool_result` block reports the error code `too_many_requests`.